An analyst watches an agent work through a long spreadsheet cleanup and uses the app's side panel to ask, "Which files have you checked so far?" The answer describes the previous task and knows nothing about the job on screen.

The side panel calls `askSideQuestion()` in the Claude Agent SDK for TypeScript. In versions before 0.3.280, a side question saw only the last completed turn. Version 0.3.280 improved this: asked while a turn is running, `askSideQuestion()` sees that turn, including its prompt, its replies and the tool results that have finished so far.

Once the app's developer upgrades to 0.3.280 or later, the analyst's mid-run question can be answered from the cleanup in progress. The view covers finished tool results, so the outcome of a tool call still running is not yet part of it.